**The `claude_code` preset with `append`**

In the Claude Agent SDK, the `claude_code` system prompt preset accepts an `append` value. Whatever text you put there is added to the preset's prompt, and the preset's prompt is not replaced. Use this combination to give the agent a list of tool categories for tool search, the feature that discovers and loads tools on demand. A Python example:

```python
options = ClaudeAgentOptions(
    system_prompt={
        "type": "preset",
        "preset": "claude_code",
        "append": "You can search for tools to interact with Slack, GitHub, and Jira.",
    }
)
```